Rules and profiles on Palo Alto Networks PA-Series firewalls and Panorama are the subject of six tools named in a Claude marketplace listing. Three concern rules: `get_security_rules`, `get_pbf_rules` and `get_qos_rules`. The other three concern profiles: `get_security_profiles`, `get_security_profile_groups` and `get_dos_profiles`. The plugin that lists all six is PanOS MCP.